**Matching order for `/v1/messages` refusals in linked billing**

A `401` or `503` in Claude Platform OAuth linked billing (beta) has to be identified from its status plus `error.type`, because neither includes an error code. Refusals that do include one, such as the spend limit error below, give a more exact value to match on `/v1/messages`:

```json
{"type": "error", "error": {"type": "billing_error", "message": "...", "details": {"error_code": "linked_organization_spend_limit_reached"}}}
```

In that body, `billing_error` is the broad error type, and the precise code is the string at `error.details.error_code`.